**Rate Limit - Output Tokens** is one of two rate limit charts on the Claude Console's Usage page. It covers a given Claude API rate limit, for example the one for each model, and displays two metrics: the maximum output tokens per minute reached in each hour, and the output tokens per minute rate limit currently set. The cache rate belongs to the companion chart, Rate Limit - Input Tokens.